**Q: I use Claude in chat every day. What would "working agentically" give me that chat doesn't?**

The Claude Academy course AI Fluency for Scientists (beta) draws the line this way. In a chat you direct every step, so the AI saves you time only while you are there. Working agentically means handing over a whole workflow and knowing whether you can trust the result.

The course teaches both halves in its unit "Learn to work agentically": how to hand the workflow over, and how to tell whether the output is trustworthy. By the end of that unit you have a tested skill that does part of your work the way you would, and an agent that reports on your field every week.